# Worked example: mapping an office setup tool to Zoom classic scopes

Suppose a developer is building an internal tool that prepares Zoom for a new office. The developer matches each task to a classic OAuth scope, using the scope reference in the oauth skill of the Zoom plugin for Claude (`partner-built/zoom-plugin` in `anthropics/knowledge-work-plugins`).

**Task 1: create staff users and a group for them.** Create a user and Create a group are both associated with `scim2` ("Call Zoom SCIM2 API"). Later maintenance falls under the same scope: getting, listing, updating and deleting users or groups, and deactivating a user who leaves.

**Task 2: register the conference rooms.** Add a Zoom Room belongs to `room:write:admin`, which the reference describes as "View and manage all users' Zoom Rooms information". With that scope the tool can update each room's profile and settings, adjust the Zoom Room account profile and account settings, configure Zoom Room Controller Apps, and change the Zoom Rooms app version. Using Zoom Room controls, deleting a room and deleting a Zoom Room user device are on the same list.

**Task 3: set up bookable schedules.** Insert schedules and Insert availability appear under both `scheduler:write` and `scheduler:write:admin`, each described as "Manage scheduler". The API lists of the two scopes are the same. Either one also covers patching and deleting schedules and availability, patching and deleting scheduled events, Create shares, and Single use link.

| Task | Scope |
|---|---|
| Users and group | `scim2` |
| Rooms | `room:write:admin` |
| Schedules | `scheduler:write` or `scheduler:write:admin` |